Tomasz maintains a Model Context Protocol (MCP) server that answers tool calls over HTTP. While a response stream is open for one call, he has been using it to slip in an unrelated question for the client, reasoning that the old wording only recommended against that.

SEP-2260, a Standards Track MCP proposal created 2026-02-16 with Final status, closed that gap in the Streamable HTTP transport. On an SSE stream opened by a client's POST, the server MAY still send JSON-RPC requests and notifications before the JSON-RPC response. Those messages now MUST relate to the originating client request; the 2025-11-25 specification said SHOULD. Tomasz can keep messages that serve the call being processed, but the unrelated question has to go. SEP-2260 records the design as accepted, and the current MCP specification holds the authoritative requirements.